**`client.messages.stream` on `AsyncAnthropicFoundry`**

`client.messages.stream` also streams responses on `AsyncAnthropicFoundry`, the asynchronous Foundry client of the Anthropic Python SDK. With this client the stream is opened by `async with`, and its text is read by `async for` over `stream.text_stream`. Both statements sit inside an `async def` function, which the example runs through `asyncio.run(main())`.

```python
from anthropic import AsyncAnthropicFoundry

async def main():
    client = AsyncAnthropicFoundry(
        api_key="...",
        resource="my-resource",
    )

    async with client.messages.stream(
        model="claude-sonnet-5-6",
        max_tokens=1024,
        messages=[{"role": "user", "content": "Write a haiku about programming"}],
    ) as stream:
        async for text in stream.text_stream:
            print(text, end="", flush=True)

import asyncio
asyncio.run(main())
```